**Remote sessions returned as the user's chat**

For some products, the Compliance API's Retrieve remote session messages endpoint returns a session as the messages of the user's chat. Message text the product did not show the user is left out; the `truncated` and `content_unavailable` fields relate to these omissions. An entry can stand for input outside the chat, such as a task or a reaction. Of a voice call, only what was saved to the chat is returned. Such a session can gain messages without its `updated_at` changing, so read it again periodically.